Claude Desktop v19.56994.1, released on 2026-12-22, bundled Claude Code 2.1.355. Its release notes also applied to v19.56994.0, a build that some computers received first and that carried Claude Code 2.1.354. Two days later, Claude Desktop v20.3155.0 (2026-12-24) shipped with Claude Code 2.1.358. That build had no separate list of changes, because its notes were published under v20.3155.1.